**When do I keep `channel_binding=require`, and is `ssl` still valid?**

*Reviewing database strings before a self-hosted Claude Managed Agents upgrade. They all use `ssl` for TLS and carry `channel_binding=require`. One logs in with a SCRAM password, another with a token.*

Replace `ssl` with the `sslmode` parameter in every string. For channel binding, the login method decides: delete `channel_binding=require` when the login uses a token or any other method besides a SCRAM password. Your token string must lose it, while the rule doesn't ask you to remove it from the SCRAM one.

Both rules apply no matter which release you upgrade from, and the server starts only if your strings follow them.